# Client View and Component View Compared

The zoom-meeting-sdk-web skill, part of the partner-built Zoom plugin in the anthropics/knowledge-work-plugins repository, describes two ways to embed the Zoom Meeting SDK for Web. Client View is a full-page interface driven by the `ZoomMtg` object. Component View is an embeddable, Promise-based client imported as `ZoomMtgEmbedded` from `@zoom/meetingsdk/embedded`.

| Point | Client View | Component View |
|---|---|---|
| Password field | `passWord` (capital W) | `password` |
| Zoom for Government endpoint | `webEndpoint: 'www.zoomgov.com'` passed to `ZoomMtg.init` | `webEndpoint: 'www.zoomgov.com'` passed to `client.init` |
| Zoom for Government libraries | `ZoomMtg.setZoomJSLib('https://source.zoomgov.com/{VERSION}/lib', '/av')` | `assetPath: 'https://source.zoomgov.com/{VERSION}/lib/av'` in `client.init` |
| Join flow in the React examples | `ZoomMtg.join` called inside the `success` callback of `ZoomMtg.init` | `init` awaited, then `join` awaited |

The skill's two React examples show the difference in style. Zoom's official sample, zoom/meetingsdk-react-sample, uses `ZoomMtg` and initializes imperatively instead of through React hooks. It runs `ZoomMtg.preLoadWasm()` and `ZoomMtg.prepareWebSDK()` at module level, POSTs `meetingNumber` and `role` to an auth endpoint to obtain a signature, and makes the `zmmtg-root` element visible by setting its display to block. Its `init` call carries `leaveUrl`, `patchJsMedia: true` and `leaveOnPageUnload: true`.

For Component View, the skill offers a production-ready pattern built on hooks. A `useEffect` creates the client once into `clientRef`, a `useRef<HTMLDivElement>` holds the container, and `useState` tracks `isJoining` and `error`. A `useCallback` function requests `signature` and `sdkKey` from a backend `/api/signature` endpoint with role 0, then awaits `init` (with `zoomAppRoot`, `language: 'en-US'`, `patchJsMedia: true` and `leaveOnPageUnload: true`) and `join` inside try/catch/finally.